**I'm new to healthcare IT. Why was paperwork so heavy for the cancer doctors at Banner Health in particular?**

The volume of records in a complex referral was the reason. To create a history of present illness for a referred patient, Banner Health's oncologists had to review lab results, imaging reports, treatment histories and consultation notes, which could run to hundreds of pages. Dr. Gary Walker, Chief of the Division of Radiation Oncology at Banner MD Anderson Cancer Center, said that oncology patients "can come with a whole trove of medical records." In extreme examples, he said, a referral from perhaps another clinic could have "100, 200, 300 pages of documents that we have to go through."